**`ToolError` in a computer toolset driver**

`ToolError` is how a driver for the beta computer toolset in Anthropic's Python and TypeScript SDKs refuses a call. The driver is your code that operates the desktop for Claude. The SDK should not be trusted to validate a call's input, so the driver inspects each field it uses and raises `ToolError` (throws it, in TypeScript) when it can't run the call. The message goes back to the model, such as `claude-opus-5-6`, which can then send a corrected call.

```python
from anthropic.tools import ToolError

def check_point(coordinate: list[int]) -> None:
    x, y = coordinate
    if not (0 <= x < 1280 and 0 <= y < 720):
        raise ToolError(f"[{x}, {y}] is outside the 1280x720 screenshot")
```